Two teams at an anesthesia staffing company share infrastructure. The recruiting team's Claude workspace has a data handling arrangement that sounds especially strict, so a developer building a pre-operative questionnaire summarizer proposes borrowing it for patient answers.

That workspace uses Enterprise Frontier Safeguards (EFS), and patient answers must not go there. EFS is not a HIPAA-eligible service, and Anthropic's Business Associate Agreement (BAA), the contract under which an organization processes protected health information (PHI), doesn't cover it. Its zero data retention option, EFS ZDR, is in beta. The rule is direct: do not send PHI to a workspace that uses EFS.

The summarizer needs HIPAA readiness instead, which means a signed BAA, a HIPAA-enabled organization, and supported Claude API features. If the company confirmed that its organization doesn't process PHI in order to get EFS, the PHI workload needs a separate organization.